`expires_in_seconds` is an upload parameter of the Claude Files API that determines when a file expires. Its value is a whole number of seconds, measured from the moment of upload. The smallest allowed value is 3,600 (1 hour) and the largest is 7,776,000 (90 days). Once the file has been uploaded, its expiry cannot be changed.